**"plugin panel hidden" above the Claude Code prompt**

A dim terminal row such as `▸ plugin panel hidden · ctrl+x ctrl+a or click to show` means the user has collapsed the band, the area above the prompt where Claude Code mods draw. All mod content there is hidden, its buttons can't be pressed by any means, and Ctrl+X then Tab passes over it. A band that was focused hands keyboard focus back to the prompt when collapsed. To restore it, press the keys the row lists, which follow the user's own bindings, or click the row under fullscreen rendering.